**Q: My repo has `.claude-plugin/marketplace.json` at the top and the plugin folders next to it. If I point `--plugin-dir` at the repo, will Claude Code install what the marketplace file lists?**

It won't install anything from that file, though the plugin folders can still load. In Claude Code v2.1.281 or later, `--plugin-dir` accepts a folder that keeps a `.claude-plugin/marketplace.json` beside its plugin folders. The condition is that this top-level `.claude-plugin/` directory holds no `plugin.json`.

Claude Code doesn't read the marketplace file in this case, so nothing is installed or enabled from it. What loads for the session comes from the folders: each immediate subfolder that has its own `.claude-plugin/plugin.json` manifest and a name with no leading `.` loads as a separate plugin.